An intermittent failure has stalled a firmware tester's week. She wants her AI coding tool to work out why the failure happens before it changes any code, instead of trying one patch after another.

Brendan MacLean, principal developer of the Skyline protein analysis software at the University of Washington's MacCoss Lab, built a Claude Code debugging skill for this purpose. A skill packages expertise in an open format that an agent can load. His is designed to pull Claude out of what he calls "guess and test" mode and push it toward root cause analysis before attempting any fix. Because skills can trigger manually or automatically, he tunes his most critical ones with explicit conditions. The debugging skill's description reads:

```
ALWAYS load when investigating bugs, failures, or unexpected behavior.
```

The tester could write a comparable skill with an equally explicit condition.